**Question:** In the Bio-Research plugin's PeakVI workflow, a peak counts as significant once the FDR flag is true, with no other filter. Yes?

**Answer:** No, two conditions must both hold. The PeakVI reference in the scvi-tools skill of Anthropic's Bio-Research plugin treats a differentially accessible peak as significant when the `is_da_fdr_0.05` column is true and the absolute value of `lfc_mean` is greater than 1. Because the absolute value is used, peaks pass with an `lfc_mean` above 1 or below -1. The filter is applied to the results of PeakVI's differential accessibility test on single-cell ATAC-seq data, here between two Leiden clusters:

```python
da_results = model.differential_accessibility(
    groupby='leiden',
    group1='0',
    group2='1'
)

da_sig = da_results[
    (da_results['is_da_fdr_0.05']) &
    (abs(da_results['lfc_mean']) > 1)
]

print(f"Significant DA peaks: {len(da_sig)}")
```